**Will the next upgrade finally rename `cma-onprem`?**

*I assumed `earlierNames: true` was a one-release grace period and that our self-hosted Claude Managed Agents objects would switch names afterward. Should I update our scripts in advance?*

Leave the scripts on the old names. With `earlierNames: true` in the server values file, your Kubernetes objects keep their earlier names through every upgrade.

`cma-onprem` is the name used by releases up to and including 0.15.0, and later releases use `cma-server` in its place. The setting is for deployments first installed on one of those older releases.

The adjustment runs in the other direction: documented commands use the newer names, so you substitute your own before running them. For example, a command that names the `cma-server` Deployment needs `cma-onprem` on your cluster. The `cma-server` namespace and the `cma-server-image` image aren't affected by the setting.